Before a furniture-configurator company promises customers that their Claude agents can connect with their own identity, the infrastructure lead asks what the existing MCP server must look like. It currently has no authorization layer and sits on an internal hostname.

The feature in question is workload authorization grants for Claude Managed Agents, in beta and available by request. A grant is a short-lived JWT that an authorization server exchanges for an access token. The MCP server has three prerequisites:

- It implements MCP authorization, as defined at https://modelcontextprotocol.io/specification/2025-11-25/basic/authorization (version 2025-11-25).
- It uses the streamable HTTP transport.
- It has a public `https` URL on the default port.

The configurator therefore needs MCP authorization added and a public address without a custom port, and the lead should confirm the transport as well.